Zero data retention eligibility extends to the tool search tool on the Claude API's `/v1/messages` endpoint, with restrictions that apply to Covered Models. HIPAA eligibility does not extend to it. Tool search, which lets Claude find and load tools on demand, is run by Anthropic as a server-side tool. On each call, the tool definitions in the request are searched in memory, and nothing is stored once the response is returned.